**When an MCP server can be open to everyone**

A tool that searches public help pages reads only public data, changes nothing, and is cheap to run. Those three properties make a tool safe for anyone on the internet. When every tool on an MCP server has all three, the server can work like a public website and accept requests from whoever holds its URL. Claude supports this as the no sign-in option. The condition covers all tools: if some tool isn't safe, the server needs an API key or OAuth instead, since anyone with the URL could otherwise run that tool.